**Q: With Otter's MCP Server in Claude, I can only look meetings up by date and get a short summary back, right?**

No, it covers more on both counts. Otter's MCP Server, listed as Otter.ai in the Claude marketplace, provides tools to find meetings by date, by participants, or by topics. You could look for a meeting from a certain day, one that a particular colleague attended, or one where a given subject came up. Summaries are also only one of the things you can open: the server gives access to full transcripts, summaries, and action items.